**Checking where a session's auto mode classifier runs**

Whether auto mode classification happens on the server matters for cost in Claude Code, because the server-side classifier does not charge for classifier overhead. Version 2.1.278, dated September 19, 2026, gave users a way to see the answer for the session they are in. Type the command below and read the row that release introduced, labeled `Auto mode server`.

```
/status
```